**You have an MCP endpoint URL; what does the Go request need?**

Given a ticket system's MCP server at `https://mcp.example.com/mcp`, the Claude API's MCP connector (beta) wants that URL paired with a name, such as `tickets`, that the request's toolset can then refer to. The Go SDK type for the pair is `anthropic.BetaRequestMCPServerURLDefinitionParam`, and it goes in `MCPServers`:

```go
MCPServers: []anthropic.BetaRequestMCPServerURLDefinitionParam{{URL: "https://mcp.example.com/mcp", Name: "tickets"}},
```

The call is made on `client.Beta.Messages.New`, and the request is complete only with a `BetaMCPToolsetParam` whose `MCPServerName` is also `tickets`.